**Reference: where Claude's effort parameter is available**

The effort parameter controls the number of tokens Claude spends on a response. It is a stable feature.

**Model IDs with effort support**

| Family | IDs |
| --- | --- |
| Fable | `claude-fable-5-2`, `claude-fable-5-1`, `claude-fable-5` |
| Mythos | `claude-mythos-5-2`, `claude-mythos-5-1`, `claude-mythos-5`, `claude-mythos-preview` |
| Opus | `claude-opus-5-6`, `claude-opus-5-5`, `claude-opus-5`, `claude-opus-4-8`, `claude-opus-4-7`, `claude-opus-4-6`, `claude-opus-4-5-20251101` |
| Sonnet | `claude-sonnet-5-6`, `claude-sonnet-5-5`, `claude-sonnet-5`, `claude-sonnet-4-6` |
| Haiku | `claude-haiku-5-5` |

**Top levels.** Supporting effort does not imply supporting all five levels (`low`, `medium`, `high`, `xhigh`, `max`). Both `xhigh` and `max` work on Claude 4.7 and later models. Outside that group, `max` exists only on Claude Mythos Preview, Claude Opus 4.6 and Claude Sonnet 4.6, none of which offers `xhigh`. A router that falls back from Claude Opus 4.7 to Claude Opus 4.6 therefore cannot keep an `xhigh` setting.

**Messages API defaults.** Omitting the level gives `medium` on Claude Opus 5.6, Claude Opus 5.5, Claude Sonnet 5.6 and Claude Haiku 5.5, and `high` on every other model in the table. Sending the default value and sending nothing are equivalent in behavior.

**Platforms.** Effort is stable on each of these:

- Claude API
- Amazon Bedrock and Amazon Bedrock (bedrock-runtime)
- Claude Platform on AWS
- Claude Models on Google Cloud (Anthropic managed)
- Claude Models on Google Cloud (Google managed)
- Microsoft Foundry

**Data retention.** Effort is eligible for ZDR, with restrictions that apply to Covered Models.